**Comparison: what Anthropic reports about Claude Tag and what its webinar demonstrates**

The page for Anthropic's webinar "How Anthropic works with Claude Tag in Slack" contains two kinds of content. Some statements report how Anthropic has used Claude Tag, the @Claude presence in Slack. Others describe what the session itself shows.

| Anthropic's reported usage | What the webinar presents |
|---|---|
| Anthropic had run on @Claude in Slack for the past year | A live demo of tagging it in a thread, ambient triage, and long-running tasks that hand back when done |
| @Claude was opening roughly 65% of Anthropic's pull requests (proposed code changes submitted for review) | The channels and workflows Anthropic teams use every day |
| @Claude sat in channels across engineering, GTM, support, and data science | A deep dive into permissions and the agent-identity model |

The left column consists of Anthropic's own claims as of the time the webinar page was written, and the pull-request share is stated as an approximation.

The two columns name slightly different sets of teams. Anthropic listed four areas where @Claude sat in Slack channels: engineering, GTM (go-to-market), support, and data science. The everyday channels and workflows the webinar promises to cover are drawn from three of them, namely engineering, data science, and GTM.

The permissions topic addresses a separate question from usage volume. Its stated purpose is to explain what Claude can and can't see, using the permissions setup and the agent-identity model as the frame.